**Questions and answers: workflow runs, threads and waiting in Claude Managed Agents**

*Which events follow a workflow run from start to finish?*
Seven types in the `workflow_run` namespace do. `workflow_run.created` announces the run. `workflow_run.status_running` and `workflow_run.status_idle` report its state, and `workflow_run.status_ended` closes it with a `result`. `workflow_run.phase_started` and `workflow_run.phase_ended` bracket each phase. `workflow_run.error` is the seventh.

*Does `workflow_run.error` always mean that an existing run hit trouble?*
No. The server uses it for an error of a run and also for a start that it refused.

*In a multiagent session, how can I tell which thread a message went to or came from?*
Cross-thread messages have two event types. On `agent.thread_message_sent`, read `to_session_thread_id`. On `agent.thread_message_received`, read `from_session_thread_id`.

*How do I link a thread to the run that created it?*
Read `workflow_run_id` on `session.thread_created`. It is the run's id for workflow-created threads and `null` for the rest, such as subagent threads and `anthropic.advisor` consultations.

*If the session has not gone idle, can I assume it needs nothing from me?*
That assumption fails with async tools. A call can be waiting on the client with no `session.status_idle` emitted, so a client that only responds at idle can leave the call unanswered.

*Does a retryable error end the session?*
It leads to `session.status_rescheduled`, meaning the session is (re)scheduling and ready for the orchestration system to pick it up. `session.status_running` is the event that shows the agent actively working, and `session.error` reports an error that occurred during processing.